`client.messages.create` sends a message request to the Claude API from the TypeScript SDK and is awaited for its response. A basic call passes `model` (here `"claude-opus-5-6"`), `max_tokens` (here `16000`) and `messages`, an array of turns. Each turn has a `role` and `content`; this example holds one `user` turn with a plain string.

```typescript
import Anthropic from "@anthropic-ai/sdk";

const client = new Anthropic();

const response = await client.messages.create({
  model: "claude-opus-5-6",
  max_tokens: 16000,
  messages: [{ role: "user", content: "What is the capital of France?" }],
});
```